An engineer named Dana is building a desktop writing assistant that connects to several outside tools. She is unsure where the "Allow this connection?" dialog belongs. Should each tool ask for itself, or should something central decide?

In the Model Context Protocol (MCP), version `2026-07-28`, that job belongs to the host, the application process that acts as container and coordinator. Dana's desktop app is the host. It creates and manages the client instances that talk to servers, and it controls their connection permissions and lifecycle. Security policies and consent requirements are enforced there, and user authorization decisions are handled there too, so her dialog goes in the host. Two further duties sit in the same place: coordinating the AI/LLM integration and aggregating the context that arrives through the different clients.